Certainty that a Claude Code engine on an SSH host is no longer running after a managed configuration change comes from the administrator ending it by hand. Claude Desktop can end such an engine itself when it launches and reaches the host. Resuming afterward is the user's step: opening the SSH remote session in Claude Desktop carries the work on under the updated settings.